**Reading a scanned page from the terminal**

A volunteer digitizing a local history archive has `scan.pdf` on her laptop. She wants to see what text Claude pulls out of it before writing any application code.

Anthropic's `ant` CLI can send the local PDF in one Messages request. The message holds a `document` block with a base64 source. Its `data` value is an `@` reference, a string that `ant` replaces with the named file's contents. Because `--message` is a structured flag, the reference is resolved, and the binary file is base64-encoded automatically.

```sh
ant messages create --model claude-opus-5-6 --max-tokens 1024 \
  --message '{role: user, content: [
    {type: document, source: {type: base64, media_type: application/pdf, data: "@./scan.pdf"}},
    {type: text, text: "Extract the text from this scanned document."}
  ]}'
```

The `media_type` is `application/pdf`, and the text block after the document carries the instruction.